Receiving `previous_message_not_found` from Claude API cache diagnostics is not evidence that the request changed. It reports a failed lookup: no fingerprint, the stored record used to compare requests, exists for the `previous_message_id` that was supplied. Usually the earlier request left out the `diagnostics` object, ran in a different workspace, or was sent too long ago. Sending the `diagnostics` object on every turn and keeping consecutive turns close together in time avoids it.